Marisol is a backend developer at a small startup. She spends most of her day in Claude Code, and every time she wants to check how a release is doing she has to leave the terminal and open her product analytics in a browser. Her team tracks everything in PostHog.

The PostHog plugin, listed in the Claude plugin marketplace on claude.com, removes that switch. It connects Claude Code directly to a user's PostHog analytics platform. According to its listing, the plugin gives access to PostHog analytics, feature flags, experiments, error tracking and insights from inside the AI coding tool.

To set it up, Marisol runs this command and then authenticates via OAuth with the `/mcp` command:

```
claude plugin install posthog
```

She can then type a prompt such as "Show me my feature flags" in Claude Code.